**`BetaAnalyticsSkillActivity`**

`BetaAnalyticsSkillActivity` is the object in the Claude API's beta Analytics API that holds per-skill activity data for a given day. Its companion type, `BetaAnalyticsSkillGroupBy`, names a dimension to group skill activity by. That type offers three choices, which are `"product"`, `"rbac_group_id"` and `"user_id"`.

```
BetaAnalyticsSkillGroupBy = "product" or "rbac_group_id" or "user_id"
```